Two people on one vaccine project have different Monday problems. Aiko, at the bench, must choose which construct to run next and needs earlier results fast. Her project manager, Rob, has a planning meeting at noon and wants a short account of where the work stands.

The Benchling integration in Claude, which connects Claude to Benchling R&D platform data, is meant for both roles. Bench scientists and research associates use it to quickly find and summarize the right data, whether from Benchling or external sources, and decide on next steps in their experiments. Team leads and project managers use it for concise summaries of ongoing work and its alignment with external findings, which guide project planning. Their company needs Benchling AI (Deep Research), V3 API access including the AI Agents endpoint, and Benchling remote MCP for its tenant.